**Moving out of a Claude Tag thread without starting from the channel**

A Slack conversation with Claude can reach a point where it should move elsewhere, and the way to move depends on what comes next. If it has produced several tasks that don't depend on one another, ask Claude to open one thread per task, which you can do from the thread you're in. If the same discussion should simply carry on in a fresh thread, the Claude Tag command to run is this one:

```text
!fork
```